**Design Note: Model Credentials Across Platforms Under the Cyber Verification Program**

**Context.** A security team reaches the model through more than one deployment platform and holds grants under Anthropic's Cyber Verification Program. The credential rules apply per platform, so each path needs its own design.

**Principle.** On every platform in use, all Approved Users (the people approved to use the grant) and all workloads authenticate with short-lived credentials issued and managed by that platform's native identity service.

**What each platform rules out.**

| Platform | Not permitted |
|---|---|
| Anthropic first-party API and Console | Static or long-lived API keys |
| Google Vertex | Downloaded service account JSON key files |
| Amazon Bedrock | IAM user access key pairs (access key ID and secret access key) |
| Azure AI Foundry | API keys, and exported service principal client secrets or certificates |

The first-party rule reaches beyond backend services. It includes interactive access to Claude Console, Claude for Enterprise, Claude Code, and other Anthropic application surfaces.

Amazon Bedrock has one exception: short-term Bedrock API keys are allowed if they expire within 12 hours or the length of the Bedrock session, whichever is shorter.

**Timing.** The two access levels list the same prohibitions on different schedules. Defense Access must stop using downloaded, exported, or otherwise long-lived static credentials, including API keys, by the Cutoff Date of December 15, 2026. The Red Team Access requirements name no Cutoff Date and offer no interim allowance for API keys.

**Decision.** Red Team paths are built on short-lived platform credentials from the outset. Defense paths move to the same pattern, with the migration finished by December 15, 2026.